# Worked example: new password and paths for a Basic auth credential in Claude Tag

A Claude Tag Bundle holds a credential of type `basic` for an inventory service. This type sends a username and password by HTTP Basic authentication. The team has a new password, wants the credential used on two path families only, and wants a clearer label. One request to the Claude API's beta Update Bundle Credential endpoint covers all three changes.

```bash
curl https://api.anthropic.com/v1/organizations/claude_tag/bundles/$BUNDLE_ID/credentials/$CREDENTIAL_ID \
    -H 'Content-Type: application/json' \
    -H 'anthropic-version: 2026-10-21' \
    -H 'anthropic-beta: experimental-claude-tag-2026-10-21' \
    -H "Authorization: Bearer $ANTHROPIC_API_KEY" \
    -d '{
          "display_name": "Inventory service",
          "path_prefixes": ["/api/v1/", "/stock/"],
          "auth": {
            "type": "basic",
            "username": "inventory-bot",
            "password": "new-password-here"
          }
        }'
```

**Why the username is repeated.** For `basic` and `bearer` credentials, the submitted `auth` object replaces the stored one entirely, so the username goes along with the new password. The `type` must also stay `basic`, matching the credential. Neither the username nor the password is ever returned by the API, which means both come from the team's own records. The username may be 1 to 512 bytes, and the password may be anything from empty up to 8,192 bytes.

**How the paths are read.** The two entries become the complete list of path starts. The field allows up to 8 entries, each beginning with `/` and limited to 128 bytes. Had the team sent `null` or `[]`, the credential would be allowed on every path.

**The label.** `display_name` is optional and must be a single line of 255 characters or fewer.